Setting `max_tokens` on a Claude API request places a hard ceiling on the length of the generated response, which stops Claude from producing overly long output. The API ends the response once it reaches that many tokens, possibly in the middle of a sentence or a word. Because the cut is blunt, the returned text might need post-processing. The parameter usually works best as a length control for multiple-choice or short-answer responses, where the answer appears right at the beginning.